For the monitor in Claude's Regulatory Legal plugin to surface signal instead of noise, the plugin gathers some things about the user: a watchlist, an index of the policy library and a materiality threshold for filtering what gets reported. Someone who has just installed the plugin establishes all three through one interview. The skill that conducts it is named `cold-start-interview`.